**Our vendor is moving to a different domain, and we also want a clearer label on the credential Claude uses for it. Do I have to delete it and start over?**

No. The Claude Tag API, a beta for Claude Enterprise organizations only, has an update operation for Bundle credentials, the stored secrets that let Claude call outside services from Slack. It does two jobs: it rotates the secret, and it changes a credential's name, hosts, or paths. Both of your edits fit the second job.

Have the secret on hand before you begin. Some updates must include it, and adding a host is one of them. No response from the API contains the secret, so you can't read it back from Claude Tag. Updating needs the `write:claude_tag` scope, and read-only credentials can't be updated through the API.